**The C3 inquiry arc in the `k12-lesson-plan-creation` skill**

The GitHub repository anthropics/k12-teacher-skills holds the agent skills included with Claude for Teachers. One of them, `k12-lesson-plan-creation`, loads the file `references/social_studies.md` whenever the subject is social studies or history. That file sets three habits for the subject: lessons follow the C3 inquiry arc, the output is a single lesson positioned within a unit arc, and the lesson points to primary sources.

The file lays out the C3 Framework arc in four parts. First comes developing compelling and supporting questions, which sparks curiosity and drives a unit. Second is applying disciplinary concepts and tools drawn from civics, economics, geography and history. Third is evaluating sources and using evidence, tied to disciplinary literacy and critical thinking. The fourth, communicating conclusions and taking informed action, is the civic application.

C3 has a limited job in this skill. The file calls it "an *inquiry design* framework, not a standards document", so it shapes instruction: the arc, sourcing, argumentation and civic action. What the lesson covers, and the standard quoted word for word, must come from the state standard. Claude is told never to put a C3 dimension or indicator in place of the standard, and never to fall back to C3 when a state standard is unavailable.

Although informed action belongs to the fourth part of the arc, the file tells Claude not to ask teachers about Taking Informed Action. Multi-discipline integration and curriculum context are excluded from the questions as well, because all three are out of scope for the skill.